**The `tool` helper in the Claude Cookbook latency multi-agent recipe**

`tool(name, description, properties, required)` is a small Python function in the Claude Cookbook recipe "Multi-agent teams under latency pressure and budgets" (published September 18, 2026). It wraps `properties` and `required` in an object schema and returns a client-side tool definition for the Messages API with three keys: `name`, `description` and `input_schema`.

```python
def tool(name: str, description: str, properties: dict, required: list[str]) -> dict:
    schema = {"type": "object", "properties": properties, "required": required}
    return {"name": name, "description": description, "input_schema": schema}
```

Both kinds of tool in the recipe come from it: the coordination tools agents use to talk and spawn helpers, and the task tools the developer adds.